**New to this. There's a little label at the top of the Subscriptions section in the MCP Inspector that keeps changing. What is it telling me?**

That label is the stream-status badge, and it appears on modern-era connections (MCP revision 2026-07-28). In that era a resource subscription is a long-lived stream opened with `subscriptions/listen`, whereas a legacy subscription is only a session flag, so the Inspector reports the stream's state in the section header.

The badge starts at `Connecting...` and moves to `Listening`. If the stream drops, it reads `Reconnecting...` while the Inspector re-sends `subscriptions/listen`. `Stream ended` means that the stream has closed for good. You may also see `Not acknowledged`, which means the server answered the listen with a plain result and never acknowledged it.